**One block or many in an MCP sampling message**

When a Model Context Protocol (MCP) sampling message holds just a question, such as "What is the capital of France?", the text block does not need to be wrapped in a list:

```json
{"role": "user", "content": {"type": "text", "text": "What is the capital of France?"}}
```

An array is equally valid when the message has several blocks. Both forms are allowed because `SamplingMessage` types its `content` as `SamplingMessageContentBlock | SamplingMessageContentBlock[]`. Protocol version 2026-07-28 deprecated this interface under SEP-2577, though the specification retains it for twelve months at minimum.